**Q: I assumed the EasyPost plugin for Claude was read-only, just for looking up tracking. Is that right?**

No, it does more than look things up. Once the EasyPost plugin from the Claude marketplace is connected to your EasyPost account, you can ask Claude to get shipping rates, buy labels, check delivery status, confirm live carriers, add insurance coverage, or check a claim. Checking delivery status is only one of those six requests. Two of them, buying a label and adding insurance, spend money: they charge the payment method on your EasyPost account, and the plugin's listing says Claude shows the carrier, service and price and asks you to confirm first.